The performance considerations in the sample REST API prompt of Anthropic's guide "Scaling agentic coding across your organization" number five: database connection pooling, efficient query patterns with proper indexing, response caching where appropriate, request timeout handling, and memory usage optimization. For the database schema, the same prompt asks Claude Code to create PostgreSQL tables with proper indexing, constraints and relationships, and to include migration scripts for easy setup.